**Q: Claude is five tool calls deep into a task. Can I drop the effort right there, between calls, with a system message?**

You can append the message, but the new level won't begin yet. Under per-message effort, a Claude API beta for select models, a level starts only at a `user` turn with new input. The turns in which your code returns tool output, holding nothing but `tool_result` blocks, don't count as new input. The level you set therefore stays pending while the loop exchanges tool calls and results. It starts when the next `user` turn with new input arrives, and it lasts until a later message changes it. The request also needs the `mid-conversation-output-config-2026-07-01` beta header.